# Go-live runbook: the last AWS commands before an end customer gets EFS on Amazon Bedrock

**Who runs this:** a platform, meaning a company that serves Claude to its own customers ("end customers") through Amazon Bedrock and offers them Enterprise Frontier Safeguards (EFS). EFS keeps retained prompts and responses in storage that the customer controls.

**Starting state:** the end customer has a Bedrock project of their own, and it is linked to the user profile that identifies them to Anthropic.

**Check 1: the profile fits the customer.** A customer who arrived with a user profile and keeps it has that profile marked as eligible, with no new one created. A customer who buys API access from the platform needs the profile's access type set to `passthrough`.

**Command 1: attach storage.** The S3 bucket and KMS key belong on this project, not on the AWS account. Supply the key's ARN, the bucket's ARN and the ID of the account that owns the bucket.

```bash
aws bedrock put-project-data-retention-storage \
  --project-identifier "$PROJECT_ID" \
  --model-provider anthropic \
  --storage-destination customer_managed \
  --storage-configuration "kmsKeyArn=arn:aws:kms:us-east-1:111122223333:key/1234abcd-12ab-34cd-56ef-1234567890ab,s3BucketArn=arn:aws:s3:::amzn-s3-demo-bucket,s3BucketOwner=111122223333" \
  --region us-east-1
```

**If it fails with `ConflictException`:** AWS hasn't yet received Anthropic's approval. Wait a few minutes and run the command again.

**Command 2: enroll the project.** This is the step that turns EFS on for the customer.

```bash
aws bedrock put-trusted-access-program-project-enrollment \
  --program-identifier anthropic-efs \
  --project-identifier "$PROJECT_ID" \
  --opt-in enabled \
  --region us-east-1
```

Both commands take `--project-identifier`, so both are repeated for every end customer who uses EFS.